**Several workflow runs may start in one Managed Agents session. What do I use to match each start with its finish? A counter feels fragile.**

Use the run's ID. In Claude Managed Agents (beta), both `workflow_run.created` and `workflow_run.status_ended` carry `workflow_run_id`, so a set of strings pairs them. It begins empty and holds only the runs that have started and not yet ended. In Python:

```python
open_runs: set[str] = set()
# inside the event loop
case "workflow_run.created":
    open_runs.add(event.workflow_run_id)
case "workflow_run.status_ended":
    open_runs.discard(event.workflow_run_id)
```

TypeScript uses `const openRuns = new Set<string>();` with `openRuns.add(event.workflow_run_id)` and `openRuns.delete(event.workflow_run_id)`. No endpoint lists runs, so after a reconnect you rebuild the set by listing the session's events with `types[]` set to those two event types.